**Auditing rate limits without clicking through the Console**

*We have dozens of Claude Platform workspaces. I want a nightly job that pulls every rate limit and corrects drift. Doable? Any gotchas?*

The Rate Limits API covers both halves of that job. It reads the current rate limits for your organization and for its workspaces, and it sets rate limits on workspaces.

One gotcha matters for an audit: a stored workspace value isn't always the effective one. If a workspace limit is set above the organization's, the API accepts and saves it, yet enforcement uses whichever of the two is lower. Have your job read the organization's limits as well and compare them, so that a workspace number sitting above the organization's isn't reported as real capacity.